Owners notice immediately when their written voice drifts from one skill to another, according to Anthropic's Small Business plugin, and building a fresh voice profile each run causes that drift while also wasting the owner's time. To prevent both problems, Claude is directed to consult a stored description of the owner's voice before it writes for them and to reuse any profile found there. The direction, and the stored profile, are in the plugin's shared `voice-profile.md`.